A freelance developer has agreed to build a small tool that runs inside a client's video meetings, and she wants one working example to read before writing her own code. The Zoom plugin, a partner-built Claude plugin in the anthropics/knowledge-work-plugins GitHub repository, has one in its zoom-apps-sdk skill, titled "Quick Start - Hello World Zoom App". It is described as a complete working Zoom App and has two halves. The backend, `server.js`, is an Express server that handles installation and OAuth. The frontend, `public/index.html`, is a page that uses the Zoom Apps SDK. The example also provides a `package.json` and a `.env` template. She can find it at `partner-built/zoom-plugin/skills/zoom-apps-sdk/examples/quick-start.md`, copy the four files, and see how the server and the page fit together.